# The `mcp-proxy` settings in a Claude Enterprise MCP tunnel

The MCP tunnel stack in Claude Enterprise includes `mcp-proxy`, the component that connects to your MCP servers. Its proxy settings apply to `mcp-proxy` itself. They do not configure a forward proxy.

The configuration is strict. If it holds a key that `mcp-proxy` doesn't recognize, the proxy doesn't start. Only one field, `routes`, is required.

**`routes`** has no default. It maps each route name to an address of the form `scheme://host:port`, and the address carries no path.

**`upstream.allowed_ips`** lists the IPv4 addresses or ranges that the proxy can connect to. The dot marks nesting, so `allowed_ips` sits under `upstream`. The default covers `10.0.0.0/8`, `172.16.0.0/12` and `192.168.0.0/16`. A list that you set takes the place of that whole default, so it must name every private range that your servers still use.

**`upstream.tls.ca_file`** has no default. It is the path of a CA bundle that verifies `https://` routes, and you mount that bundle in the proxy's container.

**`upstream.tls.include_system_cas`** defaults to `false`. When it is `true`, the proxy trusts public CAs and any CA added to the image for `https://` routes. An `https://` route needs either this field set to `true` or a `ca_file`.

**`log_level`** takes `debug`, `info`, `warn` or `error`, and defaults to `info`.

This Docker Compose configuration uses an example route name and host:

```yaml
routes:
  wiki: https://wiki.example.com:443
upstream:
  tls:
    include_system_cas: true
log_level: warn
```

Because `allowed_ips` is absent here, the three default private ranges apply, and the `wiki` server's address must fall within one of them.